**Making room on a full project**

Picture a Claude project with 13 tags from active tag keys and 3 from archived ones. It has no free slot, because all of those tags count against the limit of 16 tags on a project after a request. Adding another tag through the Admin API's beta project tag endpoints would leave it with 17. Removing one of the three old tags frees a slot, and that removal is allowed even though the tag key is archived.